**Speed and effort on a Claude fallback credit retry: same rules for both?**

*Claude Platform on AWS. Want to tune both for the second model.*

They follow separate rules in the fallback credit beta. `speed: "fast"` moves in one direction: a retry can remove it and can never add it. It may stay only where the fallback model has fast mode.

Effort is more flexible. On Claude Platform on AWS, the Claude API and Microsoft Foundry, the retry can change, add or remove the top-level `output_config.effort`, even though `output_config` otherwise has to match the refused request. Two cases take that freedom away: the token came from a message thread, or the retry also has to leave out `thinking` or `output_config.task_budget`.